# Release Status Compared: Files API, MCP Tunnels and Dreams in Claude Managed Agents

Features around Claude Managed Agents sit at different release stages, and each stage changes what a request needs. This comparison reflects Anthropic's `launch-your-agent` inventory as refreshed on 2026-09-21.

| Feature | Stage | Requirement |
|---|---|---|
| Files API | Out of beta | `files-api-2025-04-14` no longer needed |
| `scope_id` filter on files | Still tied to the Managed Agents beta | `managed-agents-2026-04-01` |
| MCP tunnels | Limited research preview | Request access |
| Dreams | Research preview | Access plus `dreaming-2026-04-21` |

**Files API.** Uploading rubric files and inputs with `POST /v1/files` needs no files beta header. A request that still includes it succeeds and receives the older response shapes. The exception is listing a session's outputs with `/v1/files?scope_id=<session_id>`, where the filter requires the Managed Agents header. Listed outputs are downloaded from `/v1/files/:id/content`.

**MCP.** Tunnels are the route to private MCP servers. Remote servers use the streamable HTTP transport, and those limited to the deprecated SSE transport keep working through an automatic fallback.

**Dreams.** This async job takes a memory store and 1–100 earlier session transcripts and writes a separate, reorganized store that deduplicates, replaces stale content and surfaces insights. The input stays untouched by default, so the result can be reviewed or thrown away. The preview supports `claude-opus-5`, `claude-fable-5`, `claude-opus-4-8`, `claude-opus-4-7`, `claude-sonnet-5` and `claude-sonnet-4-6`. Jobs report pending, running, completed, failed or canceled, and they are billed at standard token rates with totals in `usage`.